The event handler for a public aquarium's maintenance agent has grown into a tangle of `if` statements mixing event kinds with permission checks. The agent logs water readings and doses tanks through functions that the aquarium's own code runs.

Those functions are custom tools in Anthropic's Managed Agents (`client.beta` in the Python SDK), and two nested `match` statements sort their calls. The outer one looks at `event.type`. The inner one looks at `event.evaluated_permission`, the permission decision attached to the call.

```python
with client.beta.sessions.events.stream(session.id) as stream:
    for event in stream:
        match event.type:
            case "agent.custom_tool_use":
                match event.evaluated_permission:
                    case "allow":
                        ...  # run the tool, send user.custom_tool_result
                    case "ask":
                        ...  # confirm; if approved, run it and send the result
            case "session.status_idle" if event.stop_reason.type != "requires_action":
                break
```

There is no deny case, because the server answers a denied call itself. This basic loop does not handle dropped streams or restarts.